**`new_tokens`, `on_hold` and `hold_reason`**

These names describe a blocked refresh in Anthropic's Python sample for Linked billing (Claude Platform OAuth, beta). `refresh_connection()` raises `RefreshOnHoldError` when a refresh token must not be sent again, and repeats it on every later call for that customer. C#, Java and PHP call it `RefreshOnHoldException`. The stored record keeps `on_hold` and `hold_reason`, which explain the hold later. The error's `new_tokens` carries the tokens to store when only the secret store write failed.

```python
class RefreshOnHoldError(Exception):
    """The refresh token must not be sent again. Don't catch this to try again.

    If new_tokens is set, only the write failed: store those tokens.
    """

    new_tokens: ConnectionTokens | None = None
```